**I'm new to Claude Code. What do I click to get a link to my session?**

The steps are the same for a Claude Code cloud session and a Remote Control session:

1. Read through the session for sensitive content first, because recipients see tool calls and their results as well as the messages.
2. Select **Share** at the top of the session.
3. Choose **Team** or **Public**, whichever your plan offers. Enterprise and Team plans offer **Team**, and Max, Ultra and Pro plans offer **Public**.
4. Select **Copy link**.
5. Send the link to the people who should read the session.

If the first step turns up something that recipients shouldn't see, leave the session set to **Private** and don't share it.